`read:compliance_user_data` and `read:compliance_org_data` divide the Compliance API's content and directory endpoints between them, and only a Compliance Access Key created in claude.ai can carry them.

| Scope | Endpoint families |
| --- | --- |
| `read:compliance_user_data` | Chats, files, projects, project attachments, sessions, users, group members |
| `read:compliance_org_data` | Organizations, roles, groups, effective organization settings |

Groups and group members sit in different rows, so the two families require different scopes.